A field-survey app runs on spotty rural connections. Sometimes its request to renew a login times out, and the developer can't tell whether the server processed it. The current code throws away the credential and shows the login screen on any failure.

Signing in with Claude (a Beta Service) gives a clear rule for refreshes, the token requests that trade a `refresh_token` for new tokens. When there is no response, a 429, or a 5xx, the app retries with the same `refresh_token`. If a `retry-after` header is present, it waits at least that long first.

The retry also shows whether the first attempt went through. If the earlier request completed, that token was already replaced, and the retry returns `invalid_grant`. On that error the survey app stops retrying and signs the person in again.